**I never wrote any `configs`, so my agent can't see the server's tools yet, correct?** *My plan was to switch them on one at a time.*

It already sees all of them. In Claude Managed Agents (beta), an `mcp_toolset` is the `tools` entry that exposes a Model Context Protocol (MCP) server to the agent. With neither `default_config` nor `configs`, every tool the server exposes is enabled:

```json
{"type": "mcp_toolset", "mcp_server_name": "github"}
```

Enabled doesn't mean unsupervised, though. The toolset's default permission policy is `always_ask`, so each tool call needs user approval before it runs. That default policy differs on Amazon Bedrock. To switch tools on one at a time, set `default_config.enabled` to `false` and enable each tool in `configs`.